**Decision guide: `messages.create(stream=True)` or `messages.stream()` in the Claude Python SDK**

The Claude Python SDK has two ways to stream a response, meaning to receive it in pieces while Claude generates it. In both snippets, `client` is the SDK client, `model` is a model name, and `messages` is the conversation.

**Choose `stream=True` when you want to see or parse the events yourself.** Add the argument to an ordinary `messages.create` call and loop over what it returns:

```python
stream = client.messages.create(
    model=model,
    max_tokens=1000,
    messages=messages,
    stream=True
)

for event in stream:
    print(event)
```

Each item is a raw event object. The loop yields a `RawMessageStartEvent` first and a `RawContentBlockStartEvent` next, and picking the text out of the events is left to your code.

**Choose `client.messages.stream()` when you want the text.** This simplified interface is a context manager, opened with `with`:

```python
with client.messages.stream(
    model=model,
    max_tokens=1000,
    messages=messages
) as stream:
    for text in stream.text_stream:
        print(text, end="")
```

The `text_stream` iterator drops everything that is not text content, so no manual event parsing is required. Text alone is usually what an application needs when it shows a reply to a user.

**Choose `client.messages.stream()` as well when you need the finished message.** After the `text_stream` loop ends, and still inside the `with` block, `final_message = stream.get_final_message()` returns the assembled message. Users get live output, and the application gets a complete message object to store in a database or process further.